**I thought Claude Code only worried about `rm -rf /`. Which directories does it actually consider off limits?**

The list is longer than the root alone. For `rm` and `rmdir`, Claude Code counts a target as a critical path, that is, a directory it protects from those commands, when it is any of these:

- The filesystem root.
- A top-level directory, which means any direct child of the root. System folders such as `/usr` and `/etc` qualify, and so does a folder like `/data`.
- Your home directory.
- Your working directory, along with each of its parents.

If you work in `/data/projects/app`, for example, that folder, `/data/projects`, `/data` and the root all count. The check can still miss some commands, so it doesn't replace sandboxing.